To show how far MP4 conversion has got and where the finished file was written, a Zoom Meeting SDK app on Windows listens for two events described in the partner-built Zoom plugin's local recording guide. A percentage, `iPercentage`, arrives through `onRecording2MP4Processing`. The outcome flag `bsuccess`, the error code `iResult` used on failure and the file path `szPath` used on success all arrive through `onRecording2MP4Done`.

```cpp
virtual void onRecording2MP4Processing(int iPercentage) override;

virtual void onRecording2MP4Done(
    bool bsuccess,
    int iResult,
    const zchar_t* szPath
) override;
```